A print shop chain moved its first Claude workspace onto its own Amazon S3 bucket by clicking through settings, then scripted the second. The developer expects both routes to hand case review to the shop's staff in the same way.

They differ. Enterprise Frontier Safeguards (EFS, in beta) needs Anthropic Human Review off, and your own team then reviews the workspace's Safety Cases. In the Claude Console, saving the workspace with a customer-owned bucket turns that review off for you, which can take up to 2 hours. In the Admin API, attaching the bucket doesn't, so the workspace update must say so in `inference_data_privacy`, as in this Python value:

```python
inference_data_privacy = {
    "safeguards_storage": {
        "type": "external",
        "external_storage_id": "estrg_01SDCCSbTxrXDpWc1phhtcfK",
    },
    "human_review": {"type": "disabled"},
}
```

An attach that fails with `human_review_on_with_external_storage` is fixed by sending `human_review` with type `disabled` in the same request.